**Schema failures before and after generation**

A schema-constrained request to Claude Opus 5.6 can go wrong at either end. It may be refused with a 400 error because the schema holds a keyword from outside JSON Schema; `nullable` is an example, and most such keywords must be dropped or replaced regardless of whether Claude Opus 5.5 took them. Less often, the response doesn't match the schema. Code should catch that ahead of JSON parsing or executing a strict tool call by looking for the stop reason `schema_enforcement_failed`, or for an error on Amazon Bedrock. Both points cover structured outputs and strict tool use.